**Migration note: stop rewriting `system`, start appending (Python)**

An analytics assistant built on the Claude Messages API used to add new rules by editing its top-level `system` string. That string sits near the start of the cached prefix, so each edit missed the prompt cache for the messages after it. On Claude Opus 5.6 the rule can travel as a mid-conversation system message: an entry with `"role": "system"` in `messages`, whose `content` is a string or content blocks like any other turn.

```python
client = anthropic.Anthropic()

history = [
    {"role": "user", "content": "Which table holds the orders?"},
    {"role": "assistant", "content": "The orders table."},
    {"role": "user", "content": "Write a lookup by customer name."},
]

response = client.messages.create(
    model="claude-opus-5-6",
    max_tokens=1024,
    cache_control={"type": "ephemeral"},
    system="You are a data analysis assistant. Be concise.",
    messages=history + [
        {"role": "system", "content": "From now on, write all SQL as parameterized queries."},
    ],
)
```

**What stays.** The top-level `system` field continues to hold guidance meant for the entire conversation. Only late-arriving rules move into `messages`.

**What a new rule governs.** It applies from its position onward. If it clashes with the top-level `system` text, the appended message wins for the turns after it, and a still later system message outranks this one. A rule can be superseded by appending again.

**What caching needs.** The top-level `cache_control={"type": "ephemeral"}` argument enables automatic caching; a request with no `cache_control` at all caches nothing and pays the regular input price for its full history. With caching on, the earlier turns are unchanged and are read from cache.

**How to verify.** Test on a long session. A three-turn history like this one is under the minimum cacheable prompt length, so `cache_creation_input_tokens` and `cache_read_input_tokens` report 0 until more conversation accumulates.